Plans to reuse an Amazon S3 bucket, bucket name, encryption key, or roles under a second Anthropic organization should be dropped once the first organization has used them for customer-owned storage. In the Enterprise Frontier Safeguards (EFS) beta, all four become tied to one organization, and the tie is to be regarded as permanent. The trigger is the bucket's first use: saving a workspace with the bucket selected, creating a workspace with it, or the first successful attach request in the Admin API.